Over one long afternoon, Hana corrected Claude's competitor comparison a dozen times: different row groupings, stricter wording for what counts as a win, no marketing adjectives. The result is finally right, and she dreads repeating those corrections next quarter.

In Claude Cowork she can capture that work as a skill. A plugin skill such as `/competitive-brief`, from the Product Management plugin, is a starting point that she can customize with her own practices and expertise. Alternatively, she can save what she has done as a skill of her own. This prompt, sent in the same task, covers both routes:

```
Make what we've done in this task so far into a skill, or edit the /competitive-brief skill with my feedback.
```

It takes a few minutes of conversation, and the skill runs with her standards from then on.